**Q: Quickest way to review recent EV charging sessions with Claude's Monta plugin?**

Run `/charges`. In the Monta plugin listed in the Claude marketplace, that command shows recent Monta charging sessions for a period. It also provides a summary with three parts: energy, revenue and failures. An operator reviewing a past week, for example, would see the sessions together with how much energy and revenue they account for and what failures there were. A separate command, `/charger-report`, gives sessions and kWh per charge point for a team and period.